**`allowedWorkspaceFolders` and saved logins in Claude Desktop**

`allowedWorkspaceFolders` can be what turns the sandbox on in Claude Desktop. Claude Code 2.1.345 (December 10, 2026) told Claude Desktop admins of a change for that case: when only `allowedWorkspaceFolders` turned the sandbox on, sandboxed commands in the Code tab could again read saved SSH and cloud logins. The change was limited to setups where nothing else enabled the sandbox.